A newsroom's publishing CLI inspects the format of its token locally before it makes any request. The team's agent, on Claude Managed Agents in a cloud environment, was given a vault `environment_variable` credential, so its shell holds an opaque placeholder and the real secret is substituted only at egress. The CLI refuses the placeholder.

This is one of four cases in which the secret should stay host-side, behind a custom tool:

- self-hosted sandboxes, where env-var credentials are not yet supported
- clients that reject the placeholder via local format validation
- secrets that must never leave your infrastructure
- calls that need host-side binaries

The newsroom declares a custom tool on the agent. When an allowed `agent.custom_tool_use` event arrives, its orchestrator (the process reading the session's SSE stream) runs the CLI with the real token and replies with `user.custom_tool_result`. Outside these cases, the vault credential remains the first-class answer for cloud environments.